A commercial litigator must write the statement of facts for a motion asking the court to rule without a trial, and he is facing hundreds of exhibits with no obvious starting point.

If an element chart exists for the count, it offers one. The `/claim-chart` skill in Anthropic's claude-for-legal `litigation-legal` plugin links to `litigation-legal:brief-section-drafter` because the fact section of an MSJ (motion for summary judgment) brief is often built directly off the supported rows of an element chart. An element chart maps each element of a cause of action or defense to evidence, with every cell pin-cited. Rows in the `supported` state appear white in the civil spreadsheet, and each evidence column is paired with a hidden source column holding the verbatim quote and pin cite.

The chart itself is a draft, not a brief or a filing, and the attorney verifies its citations.